A validator written at a car rental company flags a conversation as corrupt whenever the same speaker appears twice in a row. It fires several times a day on perfectly ordinary chats with Claude.

The validator sits in an AI security server for Inference hooks, the Claude Enterprise feature that submits governed requests for an allow or deny verdict. Each entry in `messages` has a `role` of `user` or `assistant`, but strict alternation isn't promised. A turn whose every block is excluded from the transcript is omitted entirely, which can leave two same-role entries side by side.

The `user` role also doesn't always mean a person typed something. Tool results appear under `user`, matching the public Messages API content model. The developer deletes the alternation check and reads each entry's `role` and each block's `type` directly.